A QA tester for an event-ticketing platform is listing cases for "venue goes through the approval screen a second time" and asks how many results to expect.

The answer is three. The platform uses Linked billing, a beta Claude Platform feature in which a customer's approval creates a connection between its Claude organization and a user profile. When that profile already has a connection, the result of the code exchange that follows approval depends on the connection's scopes and the scopes newly approved:

| Approval | Result | Action |
| --- | --- | --- |
| `billing:attribution` again | Same connection ID, new access token | Store the token |
| `billing:attribution offline_access` again | `invalid_grant`, connection unchanged | For new OAuth tokens, unlink and have the customer link again |
| Other scopes | Earlier connection and its OAuth tokens end, and a new connection has a new ID | Store the new ID and tokens |

Each row becomes one test case.